The Code session sandbox in Claude Desktop on Claude for Government is an operating-system-level sandbox that wraps the shell commands Claude runs on macOS and Linux. The application builds it from two organization settings on the Config page: **Allowed network hosts** and **Allowed workspace folders**. It is active whenever at least one of those settings restricts access, and the default configuration does restrict access, so the sandbox is normally in place.